Each row of cost data from the Claude API's beta organization analytics cost endpoint (`/v1/organizations/analytics/cost`) is broken out by a set of dimension values, and `cost_type` and `token_type` are included among them. The object that carries these values for one row is called `BetaAnalyticsCostGroup`, which the API reference also labels Beta Analytics Cost Group.